**Writing a script in one call and running it in the next**

Claude can ask for a command that writes `fetch_joke.py` and, on a later tool call, ask for `python fetch_joke.py`. The second command finds the file where the first one left it. A directory change or an environment variable set earlier would carry over in the same way. This continuity exists because the developer's application feeds every command to one bash process that stays alive between calls, which is how sessions of the Claude API bash tool (`bash_20250124`) are meant to be run.